**Q: If I switch to fetching HTTP headers, do I lose the nice message object and have to decode Claude's reply by hand?**

You keep both. The Anthropic Python SDK has a `.with_raw_response` property, available on a resource such as `client.messages` and on the client itself. Calling a method through it gives you the raw HTTP response, with headers and other metadata. Then `.parse()` returns the very object that `messages.create()` would have given you.

```python
from anthropic import Anthropic

client = Anthropic()

response = client.messages.with_raw_response.create(
    max_tokens=1024,
    messages=[{"role": "user", "content": "Summarize photosynthesis"}],
    model="claude-opus-5-6",
)

print(response.headers.get("request-id"))
message = response.parse()
print(message.content)
```

Here `request-id` comes from the headers, and `message.content` works just as it does after an ordinary call.